Identifying regulatory relationships between ATAC peaks and genes can start from a trained MultiVI model. Imputed RNA expression comes from `model.get_normalized_expression()`, imputed ATAC accessibility comes from `model.get_accessibility_estimates()`, and the two are correlated for peaks located near gene promoters.

```python
# Get imputed values
rna_imputed = model.get_normalized_expression()
atac_imputed = model.get_accessibility_estimates()
```

The scvi-tools skill's MultiVI reference, in the bio-research plugin of anthropics/knowledge-work-plugins, calls this approach peak-to-gene linking.